Availability of Claude's web search tool is stable on these platforms:

- Claude API
- Claude Platform on AWS
- Claude Models on Google Cloud (Anthropic managed)
- Claude Models on Google Cloud (Google managed), listed with basic `web_search_20250305` only
- Microsoft Foundry, listed with basic `web_search_20250305` only

Dynamic filtering, which trims results with code on `web_search_20260209` and later, runs on the first three and on Microsoft Foundry deployments hosted on Anthropic.